**Taking tools away from the model during a skill**

An author of a Claude Code skill or slash command may want certain tools unavailable to the model for as long as the skill is active. Claude Code 2.1.152 (May 27, 2026) made this configurable in the skill's or command's own frontmatter, where the author set the field `disallowed-tools`.